Priya manages paid campaigns for a small furniture retailer. She would like to ask Claude how the ads are doing, but the campaigns took months to tune and she does not want a chat session pausing an ad or moving a budget by mistake.

Adspirer Marketing Analytics, a plugin in the Claude marketplace made by Adspirer, fits that limit. It provides read-only marketing and advertising analytics from Claude. The data comes through Adspirer's hosted Analytics MCP server, where MCP (Model Context Protocol) is the way Claude connects to an outside service. Read-only means the plugin reports and diagnoses rather than edits, and Adspirer's listing says so directly: "It never changes your accounts." Priya can add it with the listing's "Add to Claude" button, and any change to her campaigns stays a step she takes herself.